Retention that can't be switched off may reach beyond the people who deliberately picked a keyed workspace. In a Claude Platform organization on legacy zero data retention (Legacy ZDR), it can also cover requests from people who made no workspace choice. That happens when the customer-managed encryption key (CMEK) is attached to one particular workspace, the default workspace.